A QA engineer named Lotte is about to try her company's new "attach a file" tool from Claude, but she can't tell whether her Claude account is even allowed to move files to connectors. Her account belongs to a Team organization.

Testing file transfers for Claude connectors, the experimental feature that lets MCP tools receive and return files, requires a Claude account with access to it. Anyone who lacks access, or isn't sure, emails `mcp-review@anthropic.com` with the account's email address and asks to turn on file transfers for testing. For a Team or Enterprise organization, the email includes the **Organization ID**, found under **Organization settings > Organization and access**.

On those plans an Owner must also turn on the toggles under **Organization settings > Connectors > File transfers**. Lotte's tests should use made-up files, not real ones.